**`deniedMcpServers` URL entries (Claude Code 2.1.318)**

`deniedMcpServers` URL entries block more than before as of Claude Code 2.1.318. They now also block Anthropic-provided servers whose upstream URL matches the entry. They likewise block connectors in cloud sessions and on self-hosted runners, where the session is given the connector's own URL. Outside those cases, a connector has to be denied by its name.